A build engineer helping with Anthropic's Java client library sees a fix land in the repository. A teammate asks whether someone now has to upload a new version by hand before Gradle and Maven users can get it.

The answer depends on how the change was made. According to the CONTRIBUTING.md of the anthropics/anthropic-sdk-java repository, changes made via the automated release PR (pull request) pipeline should publish to Maven Central automatically. Maven Central is where the `com.anthropic:anthropic-java` artifact is listed. For the other case the file is advisory: "If the changes aren't made through the automated pipeline, you may want to make releases manually." The engineer therefore checks which path the fix took. If it went through the pipeline, publishing should happen automatically, and if it did not, a manual release may be called for.